Go developers using Claude on Amazon Bedrock begin by identifying their endpoint. An application that targets the `InvokeModel` API on `bedrock-runtime` uses either `bedrock.WithConfig(cfg)` or `bedrock.WithLoadDefaultConfig(ctx)`. One that targets `bedrock-mantle` uses `bedrock.NewMantleClient`, whose streaming runs over SSE. All three functions come from a single Anthropic Go SDK import path, `github.com/anthropics/anthropic-sdk-go/v2/bedrock`.